**Q: How do I tell a normal finish from an API error or an interrupt using Claude Agent SDK hooks?**

Each ending has its own hook event, and you register a callback function for the ones you care about.

- `Stop` fires when agent execution stops. Saving session state before exit is a typical use. It works in both Python and TypeScript.
- `StopFailure` fires when the turn ends with an API error instead of a normal stop. Use it to log failures or send alerts. It is TypeScript-only.
- `Interrupt` fires when an interrupt ends the main conversation's turn. You can log the interrupt's source and reason there. It is also TypeScript-only.

Of these three, the Python Agent SDK gives you only `Stop`.